**"Rate chats" and where thumbs feedback goes**

"Rate chats" concerns feedback whose recipient is Anthropic. When a member of a Claude Team or Enterprise organization gives a thumbs up or thumbs down, that feedback is submitted to Anthropic. Through "Rate chats", the organization's Primary Owner or an Owner can manage whether members are able to submit it.